Running `cma-server-admin login` does two things in order for a developer on a self-hosted Claude Managed Agents server. First, it opens the identity provider's sign-in page in a browser. Second, it writes a profile for the `ant` CLI, named `cma-server`. That profile lets the developer use `ant` under their own identity. The profile alone does not keep requests on the server, so the developer also sets `ANTHROPIC_BASE_URL` to the URL given to `login`.